**Q: I'm new to Canva's autofill. My template came back looking polished, but there are white boxes where the product picture and headline belong, and nothing complained. What happened?**

That matches a failure described in the gotchas file of the canva-creator skill, which ships in Anthropic's small-business plugin. Autofill is the Canva feature that fills a template's fields with your values. According to the file, autofill silently renders empty placeholders in two cases: when a field's value is missing, and when the `asset_id` it references doesn't exist. What you get is a professional-looking template with blank white rectangles where the product photo and headline should be. The file's example shows half the designs returning with empty image placeholders because the product photos hadn't been uploaded before the `POST /autofills` calls were fired.